**Claude Code background session: how do I jump in, check its output, or kill it from the shell?**

There is a command for each:

```bash
claude attach <id|name>
claude logs <id|name>
claude stop <id>
```

`claude attach` attaches to the session in your current terminal, putting you in the full conversation. `claude logs` prints the session's recent output. `claude stop` stops the session, and `claude kill` is accepted for it too. The ID is the short identifier printed by `claude --bg`. Passing a name to `attach` or `logs` requires Claude Code v2.1.290 or later, and `attach` opens a session by name only while its process is running. Background sessions are part of agent view, which is in research preview.